A law firm with a Claude Enterprise organization is building an eDiscovery exporter. It already lists claude.ai chats, but the list holds only names and dates, and the lawyers need the actual conversations.

The Compliance API's Get chat messages endpoint supplies them. It is available only to Claude Enterprise organizations and needs a Compliance Access Key with the `read:compliance_user_data` scope. Call it once per chat ID:

```bash
curl --fail-with-body -sS \
  "https://api.anthropic.com/v1/compliance/apps/chats/claude_chat_01H5CWunD7RpVJ5bHa8RCkja/messages" \
  -H "x-api-key: $ANTHROPIC_COMPLIANCE_ACCESS_KEY" \
  -H "anthropic-version: 2026-10-21"
```

The response has two parts. At the top level is the chat's metadata: `id`, `name`, `created_at`, `updated_at`, `deleted_at`, `href`, `model`, `organization_uuid`, `project_id`, `user` and `tags`. Beside it is `chat_messages`, an array of messages sorted by `created_at`. The exporter can therefore write the header and the transcript of a record from the same response.